**Provider categories for Claude Compliance API integrations**

Claude Compliance API integrations, which bring Claude activity into third-party security tools, come from providers in these categories: DLP (data loss prevention), SASE (secure access service edge), data security, SIEM (security information and event management) and security operations, identity, eDiscovery, AI security posture management, and AI observability and telemetry infrastructure. A security, compliance or IT platform that has built its own Compliance API integration can apply to join the program.